Seeing `/code-review` start after you typed `/ship` means that Claude Code's `/ship` command, which opens pull requests and merge requests, isn't available in that session. The message `Unknown command: /ship` and a `/` menu with no `/ship` entry point to the same condition. For someone working in a cloud session, the remedy is to switch to a local clone and type the command in the Claude Code CLI there.